A bookkeeper at a podcast-transcript search company opens the cloud bill expecting token counts and finds a quantity of 42,000 in an unfamiliar unit. The company uses Claude Platform on AWS, and the unit is the Claude Consumption Unit (CCU). A CCU is a unit of measure that exists solely for invoicing on Marketplace Platforms, such as Claude Platform on AWS and Claude in Microsoft Foundry, where usage is invoiced in CCUs instead of per million tokens (MTok). The price of one CCU is fixed at $0.01 USD, so 100 CCU stands for $1.00 USD of fees owed, calculated after any discounts. Dividing the quantity by 100 gives dollars: 42,000 CCU is $420.00 USD. The figure measures fees, so the bookkeeper should not read it as a number of tokens.